Tasklet's team found Claude particularly reliable in unattended operation, where it took careful, considered actions when uncertain. Tasklet's agents run in the cloud and fire on triggers, and the product used Claude Sonnet 4.6 and Claude Opus 4.6 at the time of Anthropic's case study. CEO Andrew Lee explained why this counted: “Safety and reliability matter a lot when agents are running autonomously without human oversight.”